**Q: One of our dream jobs on the Claude API ended as `failed`. How do I find out why, and is everything it wrote rolled back?**

Read the dream's `error` field. In the Claude Dreams API (beta), `failed` means the dream, an asynchronous job that reorganizes a memory store, stopped with an error. `error.type` is a code such as `timeout` or `internal_error`, and `error.message` is a human-readable explanation.

The writes stay in place. If `outputs` references a memory store, that store keeps what the dream wrote before it stopped, and it isn't the complete result. With `output_behavior` set to `update_existing`, that store is your input memory store. If the dream failed before recording an output store, `outputs` can stay empty.